Amara, a product manager, has two estimates for a feature that lets Claude act on an outside service. One engineer will hand-write everything Claude can call, and the other will connect to a ready-made server. The second estimate is far smaller, and she wonders whether Claude is doing something different in that plan.

In both plans Claude uses tools, meaning it calls functions to accomplish tasks. The first plan is direct tool use, in which the developer authors everything: every tool schema (the tool's definition) and every function (the code that runs). The second plan uses the Model Context Protocol (MCP), where an MCP Server wraps the outside service and supplies the tool schemas and functions already defined. That difference in authorship dramatically reduces the development work on the team's end, which accounts for the gap between Amara's estimates.